**A conversation about a market research agent on Claude Opus 5.6**

Priya showed Tomás the logs of an agent that calls the Claude API with search and document tools. Since moving from Claude Opus 5.5 to Claude Opus 5.6, it read more than its reports needed.

"Claude Opus 5.6 can do that on some tasks," Tomás said. "This isn't coding work, so put this at the start of the system prompt. It isn't recommended for coding."

```text
Keep each tool output small. Use narrow search terms and print only the few lines or the one section you need. Widen only if the first look misses. The reader sees only your final answer, not your research, so anything you found and left out is lost to them.
```

She asked about drawbacks. He said that in Anthropic's testing the text reduced needless research and cut cost 10–33 percent on document and research tasks, but slightly lowered web research and workflow evaluation scores. She should check quality on her own tasks.

"Can I swap the system prompt in conversations already running?"

"Only in new ones. A mid-conversation edit can fail the prefix check and return a 400 error. For a conversation in progress, add the instructions in a new message."

Priya wondered whether to give Claude Code the same text. Tomás said it wasn't needed: the pattern is for applications calling the API directly, and Claude Code builds its own requests and prompts. It could, however, update her application's prompts:

```text
/claude-api update my prompts for claude-opus-5-6 using https://platform.claude.com/docs/en/build-with-claude/prompt-engineering/prompting-claude-opus-5-6. Only fix behavior that I confirm.
```